The campaign-plan skill in Anthropic's marketing plugin divides campaign messaging into four parts. The core message is one sentence capturing what the audience should think, feel or do. Supporting messages, 3-4 of them, provide evidence, address objections or elaborate on benefits. Proof points back each supporting message with data, case studies, testimonials or third-party validation. Differentiation states what makes the offering different from alternatives, and doing nothing counts as one of those alternatives.